**Seeing which rate limits a Claude API workspace has**

To find out what rate limits a given workspace has, a developer sends a GET request to the `rate_limits` path under that workspace, putting the workspace's ID in place of `{workspace_id}`:

```
GET /v1/organizations/workspaces/{workspace_id}/rate_limits
```

The call covers one workspace at a time, the one named in the URL. In the Claude API reference this operation goes by the name List Workspace Rate Limits.